A platform engineer who manages many Claude skills (packages of instructions and files that extend Claude) worries that they will crowd out the conversation itself. He asks how much of each one Claude actually holds in its context window.

The skill-creator skill in Anthropic's financial-services repository describes progressive disclosure, a three-level loading system for managing context efficiently:

1. **Metadata**, meaning the name and description, is always in context and runs to about 100 words.
2. **The SKILL.md body**, the skill's Markdown instructions, loads when the skill triggers and stays under 5k words.
3. **Bundled resources** load as Claude needs them. The guide lists their size as unlimited, because scripts can be executed without being read into the context window.

For the engineer, this means a skill that hasn't triggered has only its short metadata in context. Its instructions and bundled files come in later, if at all.